Malware turns up on the machine that relays Claude's questions to a plant nursery's greenhouse-sensor servers. The developer drafts a to-do list with "inspect every link for tampering" as its own final item and wonders whether that duplicates something.

The machine hosts a research preview MCP tunnel in Claude Enterprise whose page shows a **Beta token**. The same path applies when the page says "Use connect tokens for this tunnel." If a cluster, a host or an Owner's account could be exposed, an Owner first revokes each active Tunnels API key on the **Tunnels** page, with **Manage keys** under **Tunnels API**. The team then responds to a compromised MCP tunnel, and that procedure includes the check of each tunnel.

If a tunnel that needs checking is on a release before 3.0.0, the nursery asks its Anthropic account team for the check and revokes no certificate until then.